Keeping an agent's commands apart from the node's kernel is the purpose of a sandboxed runtime in a Kubernetes cluster that hosts Claude Managed Agents yourself. Two runtimes fill that role in self-hosted Claude Managed Agents: gVisor and Kata. An operator deciding how sandboxes should run has a clear recommendation from Anthropic, which is to use either gVisor or Kata.